Ads Creation & Copy - Automations.app, a Claude marketplace plugin for creating paid ads and writing ad copy, offers lead capture through Poptin. That feature is optional. On the question of setup, the plugin's listing states "No ad account required," so by its own description an advertiser does not need an ad account to use it.